**`CLAUDE_CODE_IDLE_COMPACT_MIN_TOKENS` on a 200K context window**

Setting `CLAUDE_CODE_IDLE_COMPACT_MIN_TOKENS` to `150000` lowers the size a Claude Code conversation must reach for idle compaction, the summarizing of a conversation you've stepped away from. This matters on a 200K context window. At the default threshold of 200,000 tokens, such a conversation auto-compacts before it gets that large and so doesn't qualify. At 150,000 it does. Add the variable in settings.json:

```json
{
  "env": {
    "CLAUDE_CODE_IDLE_COMPACT_MIN_TOKENS": "150000"
  }
}
```